### Showing the bill when the budget runs out

*Chatty question, sorry! My UI streams a Claude Managed Agents session, and when the budget cap hits I'd love to print "paused, here's what it cost." I was about to retrieve the session again at that moment. Is that how people do it?*

You can skip that fetch, since the final cost of the work that hit the cap is already on your stream. The pause arrives in a fixed order: `session.thread_status_idle` for each thread as it pauses, then `session.usage`, then `session.status_idle` with `stop_reason: budget_reached`. Because `session.usage` always immediately precedes that idle event, save its `list_cost` when it arrives and display it on the idle. Read the session stream for this; child threads' streams don't carry `session.usage`.